A freelance engineer has agreed to build a small app in which several AI agents work together, call tools, return answers in a fixed structure and stream their output as it is produced. He is writing it with Pydantic AI and wants to know whether any ready-made help covers all of those areas.

The Pydantic AI plugin in the Claude marketplace on claude.com names each of them. According to its listing, it offers "Up-to-date patterns, decision trees, and common gotchas for agents, tools, structured output, streaming, and multi-agent apps." That gives him three kinds of material: current patterns to follow, decision trees for choosing between approaches, and known pitfalls to avoid. The five areas listed match the parts of his project.

The listing's stated aim is accurate Pydantic AI code from the start. He can review the plugin through its "View source" link at claude.com/marketplace/plugins/pydantic-ai and install it from there.